**To cut down on rotation, I want two-hour SPIRE tokens. Will Anthropic accept them?**

Not under the default limit. Anthropic's token-exchange endpoint, used in Workload Identity Federation for the Claude API, rejects any identity token whose lifetime exceeds the maximum configured on the federation issuer. That maximum is 1 hour by default, so a two-hour JWT-SVID (signed SPIFFE identity token) would be refused. The check covers every SPIFFE implementation, SPIRE or otherwise.

In SPIRE, two places control the lifetime, and both have to be at or below the issuer's maximum: the server-wide `default_jwt_svid_ttl`, and any override set on a registration entry.

```text server.conf
default_jwt_svid_ttl = "5m"
```

Rotation can be left to spiffe-helper, which refetches the token before it expires.